**Getting your brand's apology tone into a Claude Cowork incident review**

A customer-facing incident review should be organized like your best earlier ones and should apologize the way your brand does. Claude Cowork picks up both the structure and that tone when it has a sample to follow. Place an earlier review that you were proud of alongside the template and other incident files in the working folder. The practice is called adding an example to match.